The `batch` group type in the Claude Rate Limits API marks the entry for the Message Batches API. In the example organization response, its `group` object has only `type` and `id`, without a `display_name`. Its `models` field is `null`, and its one limiter has the type `enqueued_batch_requests`. The value 500000 below is the example's figure.

```json
{
  "id": "rlt_01EyY8kq14eviKJPgepbgBH4",
  "type": "rate_limit",
  "group": { "type": "batch", "id": "rlg_01Wn3pBz6kCg9vHtQ7mLxD5a" },
  "models": null,
  "limits": [{ "type": "enqueued_batch_requests", "value": 500000 }]
}
```